# Timeline: What Happens to Repository Skills During a Session

This walkthrough follows a Claude Managed Agents session (beta `managed-agents-2026-04-01`) that mounts a GitHub repository through the `github_repository` resource. It assumes a cloud sandbox, since self-hosted sandboxes lack support for that resource and load no repository skills.

**Before launch.** A contributor's pull request is merged, adding `.claude/skills/db-migrations/`. A skill is a directory of instructions for the agent, centered on a `SKILL.md` file.

**At session start.** The repository is checked out at the branch or commit named in the resource's `checkout`, falling back to the default branch. The platform scans the root `.claude/skills` directory of that state and makes each skill it finds available. No review step sits between the merge and this load.

**While the agent works.** For every discovered skill, the agent can see a name, a description and a path in the sandbox. When a task matches `db-migrations`, it reads that skill's `SKILL.md` along with any scripts or resources the skill ships.

**Mid-session.** A developer pushes a fix to the skill. The session doesn't pick it up, because the scan ran once. Adding a second repository to the running session triggers no scan either. The updated skill requires a new session.

**The risk on this timeline.** The merged pull request became agent instructions, which puts repository skills inside your trust boundary. An external PR, a compromised dependency or any contributor with commit access can write to `.claude/skills/`, and session tools such as `bash` and `web_fetch` give injected text real capability. Mount only repositories you trust, and audit that directory before mounting one with external contributors.